**Trying to decide which features of our app should get Claude's code execution tool. What work is it actually good for?**

Attach it wherever computation or file handling improves the answer. On the Claude API, a supported model such as `claude-opus-5-6` runs code in the tool's sandboxed container for three broad kinds of work:

- Non-trivial math: large numbers, long chains of steps, or results where precision matters
- Data work: analysis, parsing files, and building visualizations
- Running an algorithm or a simulation

Explicit requests to "run," "compute," or "execute" also trigger it. The model reports its results along with whatever charts, calculations or analysis it produced. A feature that plots trends from an uploaded CSV is a strong fit. One that only handles factual questions or creative writing gains little, since the model answers those without code.